**MYOB as a reporting ledger**

For businesses that keep their books in MYOB, the report-builder skill of Anthropic's Small Business plugin reads from MYOB and never writes to it. The profit and loss statement (P&L) and the receivables have the same shape as in QuickBooks. Revenue, expenses and net profit come from the P&L, which can be split by month or quarter and compared with the prior year. Aging of accounts receivable (AR) is built per customer from outstanding balances, which carry at-risk flags. Payables come from outstanding payables, sales from sales invoice totals, and payment terms from the standard terms.

Three hard limits apply, and the skill wants them stated in the report, not discovered mid-run. First, MYOB has no bank or cash balances, so Claude is told to say that a cash position is unavailable instead of offering AR in its place. Second, customers appear as names and balances without contact detail. Third, reporting reaches only the current financial year and the two before it. A four-year comparison is declared unavailable, since a shorter series could look complete when it is not.

Phrases such as "last quarter" or "FYTD" (financial year to date) refer to the business financial year unless the owner says calendar. Claude is instructed to resolve those dates once and reuse them throughout the run.

When no connector covers a metric, the skill offers an uploaded-file path, which it treats as a first-class mode. Claude asks plainly for an export, accepts CSV or XLSX, maps the header columns to the report's metrics, and names any missing column. The mapping is saved in the report spec for the next run, and the owner receives the usual chat summary and workbook.